`/scrape-deploy` is a command in Zyte Web Data, the web scraping plugin for Claude Code. It deploys finished spiders to Scrapy Cloud, where crawls are scheduled and monitored. The plugin's marketplace listing presents deployment as something a user can also do, in addition to the five stages of `/scrape` that end with assembling the spider.

```
/scrape-deploy
```